**Can a Cowork scheduled task ever ask me to approve a link?**

*I was told scheduled tasks never show the web fetch prompt.*

That is only true of a run that starts on its schedule, and only until you reply. Claude can ask about fetching a link in a run that you start yourself with **Run now**. It can also ask in any run after you reply in it.

A run that starts on its schedule can't ask before you reply, even if you're at your computer. Unless the task is in **Skip all approvals** mode, Claude then continues without the page. This covers Cowork tasks on your computer in the latest version of Claude Desktop, and not every account has the prompt.